Changing the AWS region on Claude Platform on AWS changes the host that receives the request, because the region is part of the hostname and not of the path. Anyone reading request logs for this Anthropic-run service can find the region in the second label of the host. Two clients configured with different `AWS_REGION` values therefore call different addresses, and both follow one pattern:

```
https://aws-external-anthropic.{region}.api.aws/v1/...
```